Linked billing button markup in Claude Platform OAuth (beta) reuses the sign-in button's `claude-button` class and inline Claude logo. Its `href` and its phrase are its own. In the sample below, `...` replaces the logo's long path data.

```html
<a class="claude-button" href="/claude/billing/link">
  <svg xmlns="http://www.w3.org/2000/svg" viewBox="0 0 24 24" width="20" height="20" aria-hidden="true">
    <path fill="#D97757" d="..."/>
  </svg>
  Link your Claude organization
</a>
```

The Claude button CSS, which holds the rules for `claude-button`, is required as well. Behavior can change during the beta.